`usage` and `model` are both objects on a freshly created `dream` resource in Claude Managed Agents (a memory-curation job, research preview on the Claude API). `usage` has four token counters that each begin at 0. `model` holds an `id` with the chosen model's name. For a dream created with claude-opus-5-6, the two fields read:

```json
{
  "model": { "id": "claude-opus-5-6" },
  "usage": {
    "input_tokens": 0,
    "output_tokens": 0,
    "cache_read_input_tokens": 0,
    "cache_creation_input_tokens": 0
  }
}
```